**I'm new to Go and to the Claude API. I have a PDF on disk, already read into a `[]byte` called `pdfBytes`. What do I do with it so that Claude can summarize it?**

Encode the bytes as base64 first, then wrap the resulting string in a document block. With the Anthropic Go SDK, the document and your instruction go into the same user message as two content blocks:

```go
b64 := base64.StdEncoding.EncodeToString(pdfBytes)

msg := anthropic.NewUserMessage(
    anthropic.NewDocumentBlock(anthropic.Base64PDFSourceParam{Data: b64}),
    anthropic.NewTextBlock("Summarize this document"),
)
```

`Base64PDFSourceParam.Data` holds the encoded string, not the raw bytes. Put `msg` in the `Messages` slice of `anthropic.MessageNewParams` and send the request with `client.Messages.New`.